One container image serves every regional deployment of a restaurant menu translator. The developer baked a Claude API configuration file into the image, workspace included, and exports a different workspace ID per region. Every region still ends up in the baked-in workspace.

The file is a profile, a named configuration that the Anthropic SDK and the `ant` CLI both read, here holding Workload Identity Federation (WIF) settings. When a profile is loaded, environment variables fill the fields it omits and never override the fields it sets explicitly. `ANTHROPIC_WORKSPACE_ID` therefore fills `workspace_id` only when the active profile does not set it.

To vary the workspace by region, the developer removes `workspace_id` from the profile, keeps the shared values such as `organization_id` there, and sets the variable in each deployment:

```bash
export ANTHROPIC_WORKSPACE_ID="wrkspc_..."
```